**Q: I'm onboarding with the TRES Finance plugin for Claude Code, and I know balance validation comes after data collection. Why do I have to ask for it separately?**

The plugin's tres-data-collection-commit skill is written that way on purpose. After reporting the result of a commit, the Tres Finance job that collects on-chain data, the skill tells Claude to suggest validating your balances against DeBank as the next onboarding step. It also tells Claude not to auto-trigger the balance validation skill, `tres-asset-balance-validation`. You must opt in because the commit runs asynchronously, and the data may not be ready immediately. Once the commit has finished collecting your current balances, you can say "validate my balances" to have the validation skill run.